**Creating and deleting streams in Bitmovin Stream Lab**

Creating a stream, creating a stream target and deleting a stream each have a matching tool name among Bitmovin's Stream Lab tools for Claude: `streamlab_createStream`, `streamlab_createStreamTarget` and `streamlab_deleteStream`, in that order. Those three are the Stream Lab entries in the tool list of the Bitmovin connector, whose Claude marketplace page names running Stream Lab tests among its uses.